**Claude Fable 5.1 in Claude Code**

Claude Fable 5.1, with the model ID `claude-fable-5-1`, was added to Claude Code, Anthropic's agentic coding tool, in version 2.1.257. That release made it the default Fable model. Claude Fable 5.1 has 1M context and is priced at $10/$50 per Mtok (million tokens). Its cache reads cost $0.25/Mtok. That cache-read figure belongs to Claude Fable 5.1 specifically, because cache-read prices differ from model to model.